**`--worktree` in the Claude Code CLI**

`--worktree`, or `-w`, starts Claude in an isolated git worktree located at `<repo>/.claude/worktrees/<name>`.

```bash
claude -w feature-auth
```

The name is optional, and Claude Code generates one when you don't supply it. The flag also accepts a reference to code under review: `#<number>`, a GitHub pull request URL, or a GitLab merge request URL. With any of these, Claude Code fetches that PR or MR from `origin` and branches the worktree from it.